**I take it `chat.editor.fontSize` only resizes diffs in the Claude Code VS Code panel? Mine seems to change code blocks too. And what sets the code font?**

Diffs are its basic job: `chat.editor.fontSize` gives the size of diffs in pixels in the Claude Code chat panel. Its reach grows when the extension's **New Look** setting (`claudeCode.newLook`, which changes the design of the chat panel and sessions list) is on. In that case, a size you set there also applies to code blocks and tool output, which matches what you're seeing. `chat.editor.fontSize` requires Claude Code v2.1.300 or later.

The typeface of code blocks and tool output comes from a separate setting, `chat.editor.fontFamily`. Both are VS Code chat font settings, which also style VS Code's built-in chat.